**Current weather now, the 5-day forecast later**

A weather bot on Claude Opus 5.5 might offer `get_weather` from the first turn and keep `get_forecast` out of the model's context for the time being. Both tools go into the same `tools` list of the Claude API request. The visible one needs `name`, `description` and `input_schema`; the hidden one has an extra key, here in Python:

```python
{"name": "get_forecast", "description": "Get 5-day forecast",
 "input_schema": {"type": "object", "properties": {"city": {"type": "string"}}},
 "defer_loading": True}
```

The request knows this tool, and a later `tool_addition` block surfaces it under the mid-conversation tool changes beta (unsupported on Claude Sonnet 5). The extra key is `defer_loading`.